**Q: I came across anthropics/riv2025-long-horizon-coding-agent-demo on GitHub. It's still actively maintained, right?**

No, it is archived. The repository was built for the AWS re:Invent 2025 demo and is no longer maintained. Its README says that no further updates, bug fixes or security patches will be made and that issues and pull requests will not be reviewed. The code is provided as-is for reference.

It contains an autonomous coding agent that builds full-stack web applications from GitHub issues, using AWS Bedrock AgentCore and the Claude Agent SDK. The README advises anyone adapting it to treat it as a starting point rather than a production-ready template, and to review the IAM policies, the agent's command allowlist and the test-verification gates before deploying to an account with real workloads or data.